# Reading a tool span from the Claude API or the Anthropic SDK

The Claude API and the Anthropic SDK record tool uses as OpenTelemetry spans named `anthropic.tool_use <tool>`, `anthropic.mcp_tool_use <tool>` or `anthropic.custom_tool_use <tool>`. A few attributes answer the basic questions about any of them.

**What kind of step is it?** All three span types set `gen_ai.operation.name` to `execute_tool`.

**Which tool ran?** `gen_ai.tool.name` holds the tool's name, such as `bash`. For a tool from an MCP (Model Context Protocol) server, a span emitted by the API leaves the server's name out of this value. The server is named separately in `anthropic.mcp.server.name`, which exists only on API spans for MCP tools. On the Messages API, it equals the `server_name` of the `mcp_tool_use` block. One exception applies on Managed Agents: after a failed connection to the MCP server, `gen_ai.tool.name` is the name that the model generated, and only spans with Full content have it.

**Does it belong to a toolset?** When the `tool_use` block has a `toolset_name`, for example `computer`, the span copies it to `anthropic.toolset.name`.

**Which request to use the tool led to it?** `gen_ai.tool.call.id` points back to it. On the Messages API, the value is the `id` of the `tool_use`, `server_tool_use` or `mcp_tool_use` block in which the model asked for the tool. On Managed Agents, it is the ID of the `agent.tool_use`, `agent.mcp_tool_use` or `agent.custom_tool_use` event.

**What input did it get?** `gen_ai.tool.call.arguments`, an attribute marked as Content, contains the tool use's `input`. Its type is `string`: the value is JSON text that follows OpenTelemetry's `ToolCallArguments` schema, so parse it before reading individual fields.